An `ip_address` of `0.0.0.0` has a defined meaning on four memory activities in the Claude Compliance API Activity Feed: `platform_memory_store_created`, `platform_memory_created`, `platform_memory_updated` and `platform_memory_deleted`. On these types it means that no client address was recorded. The value says nothing about whether the user or Anthropic performed the action.